# Onboarding checklist: your first day with Claude Managed Agents sessions

Work through this list before you start reviewing agent runs. A session is one stateful run of an agent in Claude Managed Agents.

- [ ] **Note the release status.** Managed Agents, along with its session inspection and usage tracking, is in beta. The beta covers both the Claude API and Claude Platform on AWS, and its header is `managed-agents-2026-04-01`.
- [ ] **Confirm your Console role.** Only Developers and Admins can use the session viewer, the Claude Console tool for examining an agent's work without writing code.
- [ ] **Open the session list.** Visit `platform.claude.com/sessions`. Every session in the workspace appears there with its status, agent, token usage, cost, creator and creation time. Select one and the viewer opens.
- [ ] **Try the command-line route.** In the `ant` CLI, `ant beta:sessions connect` either opens that same viewer or follows the session in your terminal.
- [ ] **Learn where consumption is recorded.** The session object's `usage` totals report what the agent's work consumed. In the C# and Go SDKs the field is spelled `Usage`.
- [ ] **Find out whether tracing is configured.** Teams that want turns, model requests and tool uses in their own observability platform set up OpenTelemetry tracing.
- [ ] **Understand how long transcripts last.** A session's transcript persists until someone deletes it. Managed Agents is not eligible for zero data retention (ZDR), with one exception: self-hosted Managed Agents under Legacy ZDR.